Claude Sonnet 3 was retired on July 21, 2025, on the same day as Claude 2.0 and Claude 2.1. Retirement had a direct effect on the Claude Platform: from that point, all requests to any of the three models returned an error. An application still targeting one of them could no longer get a response from that model.